**Q: Is hiring-screener scoring 0 to 3 per criterion? Seems coarse.**

A: It is 0 to 3, and the coarseness is deliberate. The hiring-screener skill in Anthropic's Small Business plugin uses four points per criterion because more granularity would be false precision from a one-page document. A 3 means clear evidence, at or above what the role needs. A 2 means evidence of something close or adjacent. A 1 means little evidence, but not contradicted. A 0 means the thing is absent, or the evidence points the other way.